Each occasion in a greeting-card verse generator has its own request template: birthday, retirement, new baby. The new "graduation" template fails every time, and the Claude API replies with `max_tokens: Field required`.

Three parameters are required in the request: `model`, `max_tokens` and `messages`. Leaving one out returns 400 `invalid_request_error`, which is not retryable. The recommended fix is to validate the structure before sending: `model` is a valid model ID, `max_tokens` is a positive integer, and `messages` has at least one entry.

```python
def check(request, valid_model_ids):
    assert request.get("model") in valid_model_ids
    assert type(request.get("max_tokens")) is int and request["max_tokens"] > 0
    assert request.get("messages")
```

The set `valid_model_ids` is the app's own list of exact IDs, such as `claude-sonnet-4-6`. Running this Python check on every template catches an omission before any call is made.